The knowledge-wiki quickstart lives in the `managed-agents/knowledge-wiki` directory of Anthropic's `claude-quickstarts` repository on GitHub. It is a Claude Managed Agents quickstart. Using one dynamic workflow run, it builds a real M&A (mergers and acquisitions) data room into a knowledge wiki, which is a versioned memory store. Once the wiki exists, the quickstart queries it.